When a user removes a Zoom app, or an admin blocks it, the refresh token that the app saved for that user may be revoked. Refresh tokens can also expire. A developer holding a `refresh_token` for Team Chat API calls therefore cannot assume it will keep working. This caution appears in the token management example that the partner-built Zoom plugin for Claude includes in its Team Chat skill, in the anthropics/knowledge-work-plugins repository on GitHub.